**Fable and Mythos: message thread support or not? I had it in my head that only Opus, Sonnet and Haiku were covered.**

Both families are covered. Message threads, the Claude Messages API beta in which each later request sends only the new messages, work with seven Fable and Mythos models. On the Fable side, those are `claude-fable-5-2`, `claude-fable-5-1` and `claude-fable-5`. For Mythos, the list is `claude-mythos-5-2`, `claude-mythos-5-1`, `claude-mythos-5` and `claude-mythos-preview`. To use a thread with any of them, add the `thread` parameter to your Messages request and send the `message-threads-2026-08-12` beta header on every request of the thread.